**I'm new to this codebase. In the travel example of anthropics/commerce-agents, what do `api/main.py` and `api/merchant.py` handle, and where does the memory come from at startup?**

`api/main.py` is the storefront host for ACME Travel. It includes the itinerary extension, which lays trips out day by day, and an `InMemoryMemoryStore`. That store is refilled on boot by `MemorySeeder`, which loads it from the fixture `data/memory-seed.json`. `api/merchant.py` covers two additions on the merchant side: the `today` block on the `/overview` route, and the `/occupancy` read. Both files belong to the one FastAPI process that serves the example.